An engineering manager at a training company has three meeting tools on her roadmap and must estimate the effort for each. All three need every attendee's screen to stay in step, and she wants to know how many ways there are to do that and how hard each one is.

The Collaborative Apps guide in the Zoom plugin, part of Anthropic's knowledge-work-plugins repository, lists three patterns for synchronizing shared state in a Zoom App and rates their complexity:

- **SDK messaging** is low complexity and uses connect() with postMessage().
- **Server relay** is medium complexity and uses Socket.io or WebSocket.
- **CRDT sync**, the conflict-free pattern, is high complexity and uses Y.js with WebRTC.

Going by the uses the guide gives for each, she assigns a toggle to SDK messaging, a quiz game to server relay and a whiteboard to CRDT sync.